One short paragraph has to explain which variant leads an eval hill-climb on a Claude app and which harness changes put it there. To produce it, a model goes through every round's rationale in `vN/change.md` and every round's result in `vN/summary.json`. Once the next round is scored, the old text is overwritten in full and not extended with a new entry. `/claude-api hillclimb` keeps this paragraph in `narrative.md`.